**Writing an internal runbook for six languages: where does each Anthropic SDK accept the STS token?**

*TypeScript, Go, Java, C#, PHP, Rust. We call AWS `GetWebIdentityToken` and federate to the Claude API.*

Each SDK has its own name for the Workload Identity Federation option that receives the identity token:

| SDK | Option |
|---|---|
| TypeScript | `identityTokenProvider` |
| Go | `option.WithFederationTokenProvider()` |
| Java | `IdentityTokenConfig` |
| C# | `IdentityTokenProvider` |
| PHP | `identityProvider` |
| Rust | `.identity_token()` |

The Python equivalent is `identity_token_provider`. In every language, request the token with `https://api.anthropic.com` as the audience. Your runbook should state the refresh behavior with its condition: where the option takes a token provider, the SDK calls STS again on each refresh.